More than 10 billion words read aloud worldwide is the listening volume that Anthropic's customer case study attributes to one AI reading tutor. The case study's headline figure describes these words as "read aloud and analyzed worldwide," and it adds that the tutor understands students whatever accent or dialect they speak with. The product behind the number is Amira, the reading technology from Amira Learning, a Claude Platform customer.